**My Zoom Team Chat chatbot shows key-value pairs, and I've been writing the keys as full descriptive phrases so that nobody misreads them. Is that good practice?**

The Zoom plugin's message card reference (anthropics/knowledge-work-plugins repository) recommends otherwise: keep keys concise and make the values informative. These pairs belong to the `fields` component, which displays them in columns. The recommended form looks like this:

```javascript
{ "key": "Status", "value": "Active" }
```

The reference's example of a key that is too long is this one:

```javascript
{ "key": "The current status of the request", "value": "Active" }
```

That longer key is still inside the 256-character limit for keys, so the advice concerns style and is separate from the hard limit.